**Jackson and Swagger annotations on the same member, Claude Java SDK structured outputs. Which one wins?**

Jackson wins when the two set the same schema field. The Claude Java SDK reads both families while deriving the JSON schema that Claude's response follows: Jackson Databind annotations such as `@JsonPropertyDescription`, and Swagger Core (OpenAPI 3) annotations such as `@Schema` and `@ArraySchema`. If one annotation from each family supplies a value for a single schema field, the SDK gives precedence to the Jackson one.

The rule concerns overlap on a schema field. In this example, the annotations address different things, a description and a format, so there is no conflict to settle:

```java
@JsonPropertyDescription("The date on which the article was published.")
@Schema(format = "date")
public String publicationDate;
```